The Model Context Protocol (MCP) authorization specification, version 2026-07-28, supports three client registration mechanisms, meaning three ways for an MCP client to get a client ID to use with an OAuth authorization server. They are Client ID Metadata Documents, pre-registration, and Dynamic Client Registration. An implementer picks among the three according to the scenario. Dynamic Client Registration is deprecated as of protocol version 2026-07-28 and remains available for backwards compatibility.